**`TASKS` in the fixed N-agent team pattern**

`TASKS` is the Python dict that defines the team in the Claude Cookbook recipe "Async multi-agent orchestration" (published June 8, 2026), which runs on the Anthropic Python SDK with `asyncio`. Its keys are the three agent names: `lead`, `helper1` and `helper2`. Its values are short persona tasks, and each is handed to `run_agent`, the recipe's tool-use loop, as the `first_user_turn` argument, so it becomes that agent's opening user message.

```python
TASKS = {
    "lead": "You are the lead. Introduce yourself to the others. Once everyone has introduced "
    "themselves, finish with a one-sentence summary of the team.",
    "helper1": "You are a backend engineer named Ada. Introduce yourself to the others, then wait "
    "for their replies.",
    "helper2": "You are a designer named Bo. Introduce yourself to the others, then wait for their "
    "replies.",
}
```